**Q: We want to pause one of our Claude API keys for a while and bring it back later. My understanding is that disabling is reversible. Do I have that right?**

A: You do. The Disable API Key endpoint turns a key off until it is enabled again, and the Enable API Key endpoint turns a disabled key back on. Both are POST requests on the key's ID:

```
POST /v1/organizations/api_keys/{api_key_id}/disable
POST /v1/organizations/api_keys/{api_key_id}/enable
```

Send the first to pause the key and the second to restore it. Avoid the `/revoke` endpoint for this job, because revoking turns a key off for good and can't be undone.